**Quick one: which key enables fast mode on a Managed Agents agent, and does it work on every Claude model?**

The key is `speed`, and it applies only to a model that has fast mode. In Claude Managed Agents, it goes in the object form of the agent's `model` field, the same form that carries `effort`. Replace the bare model string with:

```json
{"id": "claude-opus-5-5", "speed": "fast"}
```

Here `id` names the model, `claude-opus-5-5`, and `"speed": "fast"` turns fast mode on. If a session later supplies its own `model` override, that override replaces the agent's `model` object in full, so include `speed` in the override's object when that session should also use fast mode.